**Organize by topic, not by tool**

Results gathered from several workplace tools should be arranged around their subject matter. A reply that walks through each tool in turn, first what chat returned, next email, then cloud storage, is the shape Claude is told not to produce. In placeholder form, where `~~chat` and similar names stand for connected tools, it looks like "From ~~chat: ... From ~~email: ... From ~~cloud storage: ...". Anthropic's knowledge-synthesis skill, part of the enterprise-search plugin in the knowledge-work-plugins GitHub repository, names this an anti-pattern.